Two Claude Code customization options differ in who triggers them. With one, nothing happens unless you type it out yourself; that is a slash command. With the other, you describe your task in ordinary words, and Claude recognizes the situation and applies the relevant instructions without being invoked explicitly. The option that activates by itself in this way is a skill.